Any legal or compliance concerns found in marketing content are listed separately from the rest of the review, and they come with recommended actions. Claude is told to put them under their own heading, Legal/Compliance Flags, which follows the Summary, Detailed Findings and Revised Sections. This rule is part of the output format of brand-review, a skill in the marketing plugin from Anthropic's knowledge-work-plugins repository.